The address `mcp.makebox.ai` is the one that the Email Marketing for GoHighLevel plugin connects to. That plugin, which writes, drafts, schedules and reports on campaign emails in GoHighLevel, makes the connection through the one connector shown in its Claude marketplace listing, and the listing gives the connector's name as Makebox Ghl.